The reporting system that a health ministry relies on starts failing, and the NGO technician who supports it cannot find the cause. The senior developer is booked for weeks. Has an AI assistant ever helped with a fault of this size?

Prosper Global reported that it has. The humanitarian organization supports DHIS2, a health information system, for Pakistan's national TB program, across 7 provinces and more than 15,000 facilities. In Anthropic's "Claude for Nonprofits" Q&A, Nayid Orozco, its AI Solutions and Delivery Manager, said Claude helped the team diagnose a complex failure in that system in a single conversation. Orozco said the same diagnosis would normally take a senior developer several days, if not weeks.

The technician should note that the claim concerns diagnosis, that Prosper Global's own team did it with Claude's help, and that the time comparison is Prosper Global's estimate.